**Q: How are individual problems laid out in a review from the brand-review skill in Anthropic's marketing plugin?**

A: They go in a table under the heading Detailed Findings. The brand-review skill, from the marketing plugin in Anthropic's knowledge-work-plugins repository, tells Claude to provide four things for each issue found, one per column: Issue, Location, Severity and Suggestion. The table header looks like this:

```
| Issue | Location | Severity | Suggestion |
|---|---|---|---|
```

A reader can therefore see what the problem is, where it occurs in the content, how serious it is, and what to change. The Severity column takes one of three values: High, Medium or Low.